To give a Claude Code plugin subagent a different final segment without renaming its file, set `name` in the file's frontmatter. Claude Code normally joins plugin, subfolder, and file names with colons, so `agents/review/security.md` in `my-plugin` becomes `my-plugin:review:security`. Adding `name: audit` turns that into `my-plugin:review:audit`. The `review` segment survives because the frontmatter `name` swaps out the file-name segment and nothing else.